**A customer churned. Can I just point their EFS workspace at a new customer to save setup time?**

Don't. With Enterprise Frontier Safeguards (EFS) on Claude Platform, the customer linked to a workspace can be neither changed nor removed. The workspace stays with the customer it was linked to.

Running a second customer through that workspace and its user profile has a concrete consequence: the new customer's safety data goes to the first customer's bucket and key. In your case, the company that left would be holding it. Never share or recycle the pair. Onboard the new customer with their own approved user profile, and create a new workspace linked to them.